Credentials and duties are split across two sides in the claude-quickstarts openshell-policy architecture for Claude Managed Agents. On the operator side, clients use the operator's own API credential, and `ceiling.yaml` is signed by the policy owner. On the other side run `openshell-prover`, the audit collector `agentpolicy collect-audit`, the reviewer service `agentpolicy grow`, the OpenShell gateway, `../openshell/on-work.sh` plus `dispatcher/hook.sh`, and `start.sh`, which claims work through `ant beta:worker poll` using the environment key. That machine, keeper of the environment key and gateway client certificate, is the sandbox host.